Enterprise search, the "Ask Your Org" project in Claude for Team and Enterprise plans, can sometimes respond slowly. The possible causes are the time it takes to search across many large data sources, network connectivity issues, and high load on the connected services. Three adjustments are worth trying: narrow the scope of the search, search one tool at a time, and be more specific about the information you want.